A single `tools` entry, with no beta header on the request, is enough to enable desktop control on Claude API models and platforms that offer it. You don't name the tool and you don't state a screen width or height in that entry:

```json
{"type": "computer_toolset_20260801"}
```

This GA form is the computer toolset, the current request shape for computer use, in which Claude views screenshots and requests mouse and keyboard actions that your application executes.